**Q: What does a user see if they open Claude Desktop while the bootstrap server is unreachable?**

The user stays in the degraded sign-in state until the bootstrap server, the endpoint that supplies their configuration, recovers. The exception is a device that can use its own inference connection, meaning a connection to an inference provider that is set in the device's own configuration.

On Claude Desktop 3.6556.1 or later, the tasks, Code sessions, projects, and scheduled tasks already on the device stay listed during that time. This behavior applies at launch. An app that was already running when the outage started keeps its in-memory response and retries.